A backend developer at a small wallet startup spends part of each day in Claude and part of it looking after the blockchain infrastructure that her app depends on. She would like to handle both in one place, and she would prefer to add one integration instead of several.

The QuickNode plugin in the Claude marketplace addresses this. Its tagline is "Manage blockchain infrastructure right in Claude," and the listing says it brings enterprise blockchain infrastructure management into Claude through a single connector. That one connector carries the full set of QuickNode tools, covering endpoints, security, rate limits, logs, usage and billing. She adds it with the "Add to Claude" button on the plugin's page at claude.com/marketplace/plugins/quicknode.